Two architects argue over an old memory. Tomás insists that the Model Context Protocol (MCP) authorization specification once covered services logging in without a human. Wen read a later revision and found nothing on the subject.

Both can be right. According to the MCP proposal SEP-1046, created on 2025-07-23, the original MCP authorization specification mentioned the OAuth client credentials flow, and subsequent revisions dropped it. At the time the proposal was written, the specification was therefore silent on machine-to-machine scenarios, where an end user is unavailable for interactive authorization. That gap was the motivation for SEP-1046, which recommended adding the client credentials flow as an allowed flow. The proposal has since reached Final status. To learn what MCP requires of unattended services now, Tomás and Wen should check the current specification and its changelog.